**How do I make Claude's tool arguments conform to my schema?**

*My tools have JSON Schemas for their inputs. What's the feature called that holds Claude to them?*

Look for strict tool use. It is the Claude Platform feature that enforces JSON Schema compliance on the inputs Claude produces for your tools, that is, the arguments that come with a tool call.

Two related things are easy to mix up with it. Defining a tool is where you specify the schema in the first place, whereas strict tool use is about enforcing that schema. The SDK tool runner, which is in beta, is a helper that runs your tools, handles the agentic loop, and provides type safety and validation.